**Questions and answers on prose style in Anthropic Cookbooks**

These answers reflect the cookbook-audit skill, the rubric-based notebook review guide in the anthropics/claude-cookbooks repository.

*Should a notebook say "you" or "we"?*
Either is acceptable. The skill permits second person ("you") or first person plural ("we"), provided the choice stays consistent within a notebook.

*What tone is expected?*
The voice should be educational and agency-building, professional but approachable, and respectful of the user's intelligence and time.

*How long should paragraphs be?*
They should be short, at 3-5 sentences. Explanations should be clear and concise, active voice is preferred, and headers should break up sections.

*Is technical vocabulary allowed?*
The guideline is to avoid jargon without definition, so a specialized term should come with its meaning.

*How much theory belongs in a notebook?*
Cookbooks are not comprehensive explanations, and the skill names transformer architecture and probability theory as subjects they don't teach. Its reasoning is that users are busy learning or building and want to solve the problems in front of them.

*Must every parameter be described?*
No. Cookbooks are not reference docs, so they link to the documentation as needed in place of an exhaustive parameter listing.

*Does that mean explanation is unimportant?*
It does not. The skill says a good cookbook goes beyond today's problem and conveys the principles behind the solution, so users recognize when and how to adapt it. The intended result is users who make more informed decisions about AI system design, develop judgement about model outputs, and carry their skills over to future AI systems.